**Q: Our billing service needs extra review checks that make no sense for the rest of the repo. Can Code Review apply rules to one folder?**

Yes. On a protected branch, Claude Code's Code Review lets you add a `REVIEW.md` in most subdirectories. It adds checks for changes under that subdirectory, on top of the root `REVIEW.md`:

```text
your-repo/
├── REVIEW.md            # Root file
├── services/
│   └── billing/
│       └── REVIEW.md    # Adds checks for changes under services/billing/
└── src/
```

Protect your default branch before you rely on the subdirectory file, and check what a review reads for your branch setup. "Most" has a specific exception: Code Review skips a `REVIEW.md` in or below certain test, example, generated-code and third-party subdirectories, such as `tests`, `examples`, `generated` and `vendor`.